An internal auditor at a retail chain reviews the records of the company's agents and realizes that anyone who broke into the log server could quietly rewrite them. The Enterprise tier of action logging in Anthropic's Zero Trust guide for AI agents addresses this with immutable audit trails and integrity verification. Immutability, introduced at this tier, prevents unauthorized changes. The guide names three steps. Logs are written to append-only storage, where entries are added and not rewritten. Log integrity is verified cryptographically. Logs are replicated to prevent single-point tampering, so that altering one copy is not enough. These measures build on Foundation logging, which already records tool invocations, data access and external communications with agent identity and context.